# Worked example: running /example-command in Claude Code

The example-plugin in Anthropic's `anthropics/claude-plugins-official` repository includes example-command, a user-invoked skill, which is a skill that a person runs as a slash command. Tracing one call shows how the parts of its `SKILL.md` file fit together.

**The call.** The user types the command name and then the arguments. One of the file's usage examples is `/example-command my-argument`, and the other passes two arguments:

```
/example-command arg1 arg2
```

**The arguments.** In the body of the skill, a placeholder named `$ARGUMENTS` represents what the user supplied, which here is `arg1 arg2`. It appears in this line:

```
The user invoked this with: $ARGUMENTS
```

**The instructions.** Under "When this skill is invoked", the file gives Claude three numbered steps:

```
1. Parse the arguments provided by the user
2. Perform the requested action using allowed tools
3. Report results back to the user
```

**The tools.** The second step mentions allowed tools, and the frontmatter, the YAML settings block that opens the file, has a field for them:

```yaml
allowed-tools: [Read, Glob, Grep, Bash]
```

The `allowed-tools` field lists tools that are pre-approved for the skill. Its stated benefit is fewer permission prompts, and in this skill the pre-approval covers Read, Glob, Grep and Bash.